**Q: I've seen the sample Claude Desktop status line with a bar reading "82% of $500 used this month". Does the app track that monthly budget itself?**

Those numbers come from you. The macOS and Linux sample status line program for Claude Desktop on third-party (3P) reads `/opt/example/budget.txt`, a file that your own scheduled job keeps up to date. The file holds dollars used and the limit as two whole numbers, for example `410 500`, which yields `■■■■■■■■□□ 82% of $500 used this month`.

Unless the file holds two whole numbers, the sample prints nothing, so no line shows above the message box. The ANSI color of the filled squares and the percentage follows three thresholds:

```sh
percent=$((used * 100 / limit))
if [ "$percent" -ge 90 ]; then color=31      # red
elif [ "$percent" -ge 70 ]; then color=33    # yellow
else color=32                                # green
fi
```

Red starts at 90%, yellow at 70%, and anything lower is green.